Consider a lead agent that should send data cleanup to a low-cost worker and chart drafting to a specialist with a different system prompt and different tools. Each task is narrowly defined, and the developer wants to list and stream the separate session thread in which each helper works. Claude Managed Agents (beta) covers this with a roster, written as `subagents.predefined_agents` in a `multiagent_20261001` block. The lead agent may also have an advisor model. On Amazon Bedrock, only the `coordinator` type is accepted and advisors are unavailable.